Developers who run Claude on Amazon's platforms can have answers traced back to passages in the documents that they supply. The choice among Claude Platform on AWS, Amazon Bedrock (bedrock-runtime) and Amazon Bedrock does not change that, since all three support it with all models through the Messages API. Citations is the name of this Claude feature.